**Incident review: the test result that never reached Claude**

*What we run.* A coding agent on the Claude Messages API uses async tools, in which a slow tool call is first answered with `status: "running"` and the outcome is sent later. Our `run_tests` tool takes about 4 minutes.

*Expected flow.* Three requests are involved. The first sends the user's task, and Claude calls `run_tests`. The second follows at once with the running result, after which Claude says the tests are running and calls the `wait` tool. The third is sent when the tests finish and carries a result for `wait` together with a second result for `run_tests`, and Claude then names the failed test.

*What happened.* Our service restarted between the second and third requests. The tests completed, but nothing sent the third request, and the user got no report.

*Why nothing alerted us.* We had assumed that a request was still in flight. None was: while `wait` is pending, no request is open, and the call just sits unanswered until our application responds. The API holds no connection during a wait and measures no timeout, so no error could come from its side. It also doesn't report which calls are running. It determines a call's state purely from the conversation.

*Root cause.* Four duties belong to the application: running the work, keeping track of the running calls, doing the waiting, and sending each result when it's ready. We tracked running calls only in process memory, and the restart erased that record.

*Fix.* We now store each running call's `tool_use_id` with its job and conversation, and after a restart we resume waiting and deliver the results.